`sandbox.idleTimeout` and `sandbox.warmPoolSize` govern the pod lifecycle in the `cma-sandboxes` Helm chart, which runs Claude Managed Agents (beta) sandboxes on Kubernetes. The first sets how long a session can sit idle before its pod stops, with a default of 30 minutes. The second sets the number of pods held ready for new sessions, with a default of two. The warm pool has an exception: the chart doesn't keep one on Google Kubernetes Engine (GKE).